A lab-protocol formatter lets each research group pick a Claude model from a dropdown. For groups that pay for their own usage, the developer wants the menu to offer only models that can be charged to them.

Linked billing, the beta Claude API feature that bills requests to a customer's own Claude organization, supports these model IDs:

- **Opus:** `claude-opus-5-6`, `claude-opus-5-5`, `claude-opus-5`, `claude-opus-4-8`, `claude-opus-4-7`, `claude-opus-4-6`, `claude-opus-4-5-20251101`
- **Sonnet:** `claude-sonnet-5-6`, `claude-sonnet-5-5`, `claude-sonnet-5`, `claude-sonnet-4-6`
- **Haiku:** `claude-haiku-5-5`, `claude-haiku-4-5-20251001`
- **Fable:** `claude-fable-5-2`, `claude-fable-5-1`, `claude-fable-5`
- **Mythos:** `claude-mythos-5-2`, `claude-mythos-5-1`, `claude-mythos-5`, `claude-mythos-preview`

The dropdown for linked groups can be filtered against this list. Two entries carry a date suffix, `claude-opus-4-5-20251101` and `claude-haiku-4-5-20251001`, and should be stored exactly as written. Requests that send `billing_policy`, the body field that selects the payer, also need the beta header `user-profiles-billing-2026-10-01`.